`thinking.enabled.budget_tokens: Input should be greater than or equal to 1024` is the message of a 400 `invalid_request_error` from the Claude API. It reports that the budget for extended thinking, the deprecated fixed-budget setting for earlier Claude models such as `claude-haiku-4-5-20251001`, is under the minimum. The fix is a `budget_tokens` value of 1,024 or more, as in this fragment:

```json
{
  "max_tokens": 2048,
  "thinking": {"type": "enabled", "budget_tokens": 1024}
}
```

Unless interleaved thinking is in effect, `max_tokens` must remain greater than the new budget.